**Troubleshooting a Travel Itinerary Made with Claude**

**The schedule looks impossible to walk.**
Check whether your prompt asked for realistic timing. An itinerary request to Claude should call for timing based on actual distances and on how you will move through the day. It should also ask Claude to search the web for current recommendations. If either instruction was missing, send it as a follow-up in the same conversation.

**The document has no pictures.**
Photos are a feature you can ask for. Tell Claude: "Include small thumbnail images at key locations with links to photo galleries."

**The design feels generic.**
Give specific aesthetic instructions and ask Claude to push beyond its defaults, which is the way to get more artistic output. A follow-up can name the problem, assign a creative role and set a layout goal:

```
The color scheme feels generic. Choose something unique and aesthetically beautiful—design this like you're a creative director at a top branding agency—every choice should be intentional and elevated. Tighten the formatting to reduce white space and pack in more detail without losing readability.
```

**You can't tell where a recommendation came from.**
Ask Claude for citations with a line such as "Include sources for your recommendations—which blogs, reviews, or websites you're pulling from." With the blogs, reviews and sites named, you can verify a restaurant or museum suggestion yourself and come back to those pages later for more detail.